**Q: We just finished a design doc using Anthropic's doc-coauthoring skill. Does it leave you with any advice for afterwards?**

It has Claude give a few final tips when it announces that the document is complete, which happens if you don't ask for one more review. The doc-coauthoring skill in the anthropics/skills repository lists three. First, consider linking the co-authoring conversation in an appendix so that readers can see how the doc was developed. Second, use appendices to provide depth without bloating the main doc. Third, update the doc as feedback is received from real readers.